Six pieces of information about an RBAC (role-based access control) Group can be read through Terraform: when it was created (`created_at`), its ID (`id`), its name (`name`), the roles attached to it (`role_ids`), how it was created (`source_type`) and when it was last updated (`updated_at`). All six are read-only attributes. They come from the data source `anthropic_beta_rbac_group` in the Anthropic Terraform provider, which is beta pre-release software.